**Team A is on Claude Opus 5.5 and team B is on Claude Sonnet 5.6. Do either of them need to redo thinking or tool choice for Claude Opus 5.6?**

No. From both models, the thinking settings and tool choice settings in Messages API code carry over to Claude Opus 5.6. Each team still has two checks, and one is shared: confirm the data retention requirement that Opus 5.6 has.

The second check differs. Team A, coming from Claude Opus 5.5, should find out whether its code edits earlier turns of a conversation, since those turns must stay unchanged when thinking blocks are sent back. Team B, coming from Claude Sonnet 5.6, should replace any Sonnet model that it names as an advisor or a fallback.